**Scripts that end and calls that close mid-session**

Unfinished agent-written scripts can be terminated, and their tool calls closed, when you stop an agent in Claude Managed Agents, a beta feature. The effect covers the threads that the stop request reaches. These scripts exist in sessions with async tools, where tool calls originate from scripts the agent authors. The event responsible is `user.interrupt`, so a call that was waiting for your answer may already be closed after you send one.